**Empty files after a save to a mounted S3 folder**

A file in a mounted S3 folder can end up empty when a tool tries to append to it, rename it or change it in place, because such a save fails. The safer pattern in Claude Managed Agents on Amazon Bedrock (beta) is to assemble the file outside the folder and copy it in. Creating, replacing and deleting files all work. These rules describe an `s3_mount` resource whose `mount_as` field is set to `read_write`.